Three Google Cloud projects, one sending Claude requests, one holding a Cloud KMS key and one holding a Cloud Storage bucket, add up to three projects whose ownership the customer must prove. Proving it for the requesting project alone is not enough. This is a condition for using the data controls API, in beta on the Claude API, to set keys and buckets for Enterprise Frontier Safeguards (EFS) on Google Cloud's Agent Platform.